Trying faster prompt wordings against an eval is impossible when the project has no eval that runs. A Claude API team in that position deals with the missing eval first, for instance by accepting `/claude-api build-eval`. A team that can't build one right now can settle on the cheapest check it would accept, such as old and new outputs side by side, with results labeled "quality not checked". With a runnable eval in place, the wording trials belong to `/claude-api hillclimb` and its "Cut latency" goal.